A hotel group is happy with the Claude model behind its guest-messaging agent, yet the bill keeps climbing. Every request repeats the property handbook, weekly review summaries run as if guests were waiting on them, and nobody knows which feature uses the most tokens.

Each symptom has a matching cost strategy on Claude Platform that leaves the model unchanged:

* **Prompt caching** reduces costs for repeated context, such as the handbook. The cache read price differs by model.
* **The Batch API** suits non-time-sensitive tasks, such as the weekly summaries. Its discount can be combined with prompt caching, but it doesn't apply to Claude Managed Agents sessions, which have no batch mode.
* **Monitoring usage** means tracking token consumption to find optimization opportunities. Usage tracking is available in the Claude Console.